Dmitri finished his electrician's apprenticeship and now has a checking account and two credit cards. His statements contain words he has never learned, and he would like to ask plain questions about where he stands and get plain replies.

Personal Finance in Claude, a beta feature that Anthropic announced on November 5, 2026, is built for that kind of conversation. Dmitri connects his bank and card accounts, then asks about his money in his own words. According to Anthropic, Claude answers from his balances and transactions, so the replies draw on his actual accounts. The answers come in everyday language, and when a term is new to him, Claude can explain it. The beta was announced for the Pro, Max, and Ultra plans in the US.